A Notion query for "rebrand", "brand update", "launch messaging", "press release template" or "social media guidelines" targets operational brand content. Typing "pitch deck", "sales playbook", "email templates", "value proposition" or "competitive positioning" targets sales and marketing content instead, while "brand guidelines", "style guide", "brand voice", "tone of voice" and "messaging framework" count as direct brand searches. These three categories, with five queries each, make up the Notion query patterns of the discover-brand skill in Brand Voice, Tribe AI's Claude Cowork plugin.